**Q: We don't export anything from our planning system. My understanding is that quote-build will still put a lead time on the quote but will mark it as unchecked. Have I got that right?**

That is correct. The quote-build skill in the Claude for Manufacturing plugin uses a planning export to check a promised date against real shop load before committing to it. When no planning export is available, that check cannot run. The skill quotes a stated lead time and adds the explicit caveat "not checked against shop load". The wording makes it plain that the date was never compared with the work already scheduled in the shop.